**What `/autocompact` saves, and where**

Running `/autocompact` in Claude Code v2.1.288 or later stores a window for one model: either `"auto"`, meaning the window tuned for that model, or a number of tokens no smaller than `100000`. If the same settings file also has a top-level `autoCompactWindow`, the stored per-model value is the one used for that model. It lives in the `autoCompactWindow` field of the model's `modelSettings` entry.

```json
{
  "modelSettings": {
    "claude-opus-5-5": {
      "autoCompactWindow": "auto"
    }
  }
}
```